**Does "Couldn't verify access" mean I botched the setup? I'm linking our cloud account in Anthropic's Verification Portal for the first time, and I clicked verify seconds after granting access.**

Not necessarily. Your cloud can take a minute to apply the setup, so an immediate check can fail even when you did everything right. This holds for an AWS account, a Google Cloud project, or an Azure subscription. Wait a minute, and then click **Try again**.

If verification still fails after that, look directly under the message. The Verification Portal lists likely causes there, and you should work through them. To compare what you ran with what was asked for, click **Back to instructions**, which shows the setup again.